**Q: First time using plugins with the TypeScript Agent SDK. How do I tell it to load one, and is there a remote type I can use?**

Plugins are described with `SdkPluginConfig` objects in a `plugins` list. Each object has a `type`, a `path` to the plugin directory and an optional `skipMcpDiscovery` boolean. Only local plugins are currently supported, so `type` must be `'local'`.

```typescript
type SdkPluginConfig = {
  type: "local";
  path: string;
  skipMcpDiscovery?: boolean;
};
```

This list loads two plugins, one by relative path and one by absolute path:

```typescript
plugins: [
  { type: "local", path: "./my-plugin" },
  { type: "local", path: "/absolute/path/to/plugin" }
];
```

A relative path resolves against the `cwd` option at session start, while loading mid-session with `addPlugins` requires an absolute path.